**Viewing changes across a Claude Code session's repositories**

A Claude Code session can involve more than one repository, for instance when another is brought in with `/add-dir`, or when the session starts in a folder that contains several. From version 2.1.352 the diff view handles both cases: the session's repositories appear as tabs, and a multi-repository starting folder is supported. The command that shows this view is `/diff`.